**Reusing an existing domain entry when an add is refused**

You try to add an entry that allows or blocks a host in a Claude Tag Bundle, and the request is refused because the Bundle holds one with identical `match` and `action` values. The effect you wanted is already provided by that entry, so take its ID from `error.details.domain_id` and use it. In the Claude Tag API, which is in beta and serves only Claude Enterprise organizations, this refusal has status `409` and the code `domain_already_exists`.